**Status column for Claude Sonnet 4.5: "deprecated" or "retired"?**

*Building a model inventory dashboard with one status per model. I've seen both words used for this one.*

Both were accurate, depending on the platform, so make the column per platform. Anthropic deprecated Claude Sonnet 4.5 on September 30, 2026 and retired it on Anthropic-operated platforms, including the Claude API, on November 30, 2026. The retirement covered `claude-sonnet-4-5-20250929` and the dateless ID `claude-sonnet-4-5`, which names the same model.

On Amazon Bedrock (`bedrock-runtime`), it remained available as a deprecated model. Bedrock is partner-operated and sets its own retirement schedule. Retired means that requests fail. Deprecated means still functional but no longer recommended, and deprecated models are likely to be less reliable than active ones.